`enable_computer_use_tools` and `enable_browser_use_tools` are two feature toggles on the `Config` dataclass of the computer-use-best-practices reference implementation, a macOS demo in Anthropic's anthropics/claude-quickstarts repository. The first supplies `computer`, `computer_batch` and `open_application`, which control the screen through pyautogui. The second supplies `browser` and `browser_batch`, which drive headless Playwright. Both default to `true`, and at least one of them must be on. This command turns the browser tools off for one run and also raises the JPEG quality:

```bash
CU_ENABLE_BROWSER_USE_TOOLS=false CU_JPEG_QUALITY=85 \
  python -m computer_use "open Notes and type hello"
```